A freelance developer is scoping a Zoom Phone tool for a client and wants to know, before writing code, which parts of the API list a permission string without a level tacked on the end. The Zoom plugin for Claude, in the anthropics/knowledge-work-plugins repository, answers this in its OAuth skill's reference file, `partner-built/zoom-plugin/skills/oauth/references/granular-scopes.md`. That file maps each Zoom API endpoint to its granular OAuth scopes, the permission strings tied to individual endpoints.

For Provider Exchange, Provision Templates, Reports and Routing Rules, every scope listed ends in `:admin` or `:master`. Recordings and SMS are different: most of their endpoints also list an unsuffixed scope.

```
phone:read:call_recording
phone:read:call_recording:admin
phone:read:call_recording:master
```

So the developer can plan on an unsuffixed option for most recording and text-message endpoints, but needs a suffixed scope for the other four groups.